A reviewer who reopens a Safety Case file two months after it arrived can still read the file, which has a 2,555-day default expiry like Safety Notices and responses, yet the prompt and response copies will have expired. In an Amazon S3 Case bucket for Enterprise Frontier Safeguards (beta), those copies last up to 30 days. Changing lifecycle rules isn't the fix: dropping a required rule or adding an expiry rule fails **Test setup** or a later check. Save what you need elsewhere from `transcripts/flagged/`, the prefix holding these Transcripts.